**Q: I assumed approval rules in Managed Agents only cover Anthropic's built-in tools. Is there anything for MCP servers or tools I write myself?**

They cover all three kinds. Permission policies in Claude Managed Agents apply to the prebuilt agent toolset, to MCP toolsets (tools exposed by connected MCP servers), and to custom tools. A policy decides how a tool's calls are handled: `always_allow` runs them automatically, `always_ask` makes them wait for your approval, and `auto` has the server evaluate each one.

Custom tools differ in who carries out the decision. Your application executes a custom tool, so your application has to act on the outcome itself. It reads `evaluated_permission` on the `agent.custom_tool_use` event and runs the tool if the call is allowed.